**Can I use an InstructionsLoaded hook to stop Claude Code from loading a CLAUDE.md file I don't want?**

No. `InstructionsLoaded`, the hook event that fires when a `CLAUDE.md` or `.claude/rules/*.md` file is loaded into context, doesn't support blocking or decision control. It runs asynchronously for observability purposes, so it can't block or modify instruction loading. Claude Code also discards the hook's JSON output fields, such as `systemMessage` and `continue`, which means that returning them has no effect. What the hook can do is watch and record, for example by writing a log line for each instruction file that gets loaded.